**`.default_header("anthropic-version", "bedrock-2023-05-31")` in the Rust SDK**

This builder call sets the API version header on the Rust client for Claude on Amazon Bedrock (`bedrock-runtime`), and it is required for models numbered 4.6 or lower. It sits in the `bedrock::ClientBuilder::from_env()` chain with `.region(...)` and `.build()?`. Requests go out through `client.messages().create(params).await?`:

```rust
use anthropic::{
    platforms::bedrock,
    types::messages::{MessageCreateParams, MessageParam},
};

#[tokio::main]
async fn main() -> anthropic::Result<()> {
    let client = bedrock::ClientBuilder::from_env()
        .region("us-west-2")
        .default_header("anthropic-version", "bedrock-2023-05-31")
        .build()?;

    let model = "global.anthropic.claude-opus-4-6-v1";
    let question = MessageParam::user("Hello, world");
    let params = MessageCreateParams::builder()
        .model(model)
        .max_tokens(256)
        .messages([question])
        .build();
    let message = client.messages().create(params).await?;
    Ok(())
}
```

The model ID `us.anthropic.claude-opus-4-6-v1` would select the US regional endpoint in place of the global one.